**One automation job has to add OpenTelemetry destinations on three deployments: the Claude API, Claude Platform on AWS and Claude Models on Google Cloud. Can it reuse one secret?**

No. A destination, the setting that tells the API which OTLP endpoint receives spans and how to authenticate with it, is added through the Admin API with admin credentials specific to each platform:

- **Claude API:** sign in to the `ant` CLI as an admin, or send an `org:admin` token for a service account that has the admin role. A Console Admin API key is always refused for destination changes, and other API keys are refused by default.
- **Claude Platform on AWS:** sign the requests with your AWS credentials.
- **Claude Models on Google Cloud (Anthropic managed):** use Google Cloud credentials with the SDK, the CLI or HTTP requests.